Claude Max usage limits apply right away after an upgrade from Claude Pro, and usage starts fresh under them. This matters to a Pro subscriber who has already reached the Pro limit: once the upgrade is confirmed, that person can keep using Claude and does not have to wait for the session to reset.